A lab head compares two tables of prediction scores produced on different days and asks whether their numbers can be set side by side.

In Binder Gauntlet's back-test against PD-L1 (`backtests.md`, Anthropic's anthropics/life-sciences repository), the control proteins, called anchors, were measured again in the new batch. On "all three", the mean ipSAE interface confidence of fast ESMFold2, full ESMFold2 and Protenix, the binder anchors scored high: natural PD-1 ectodomain (PDB 4ZQK, chain B) 0.83 and engineered high-affinity PD-1 (PDB 5IUS, chain A) 0.84. The negative anchors sat near zero: shuffled natural PD-1 0.00 and barstar (PDB 1BRS, chain D) 0.03. These values reproduced the rubric's Part 3 table, measured the day before, to within 0.02 in every entry, which puts the two batches on one ruler.